**We're planning a fairly big Claude rollout across several teams. Who at Anthropic do I talk to, and do I have to go through them before starting?**

Anthropic's sales team is the contact for this kind of project. According to the Contact sales page on claude.com, the team can provide resources for custom support in two cases: work with the Claude API, and deployments that are large and complex. A big rollout with many moving parts fits the second case.

Talking to sales is not the only way in. Customers who want to get started right away can explore Anthropic's self-serve plans instead. For articles, product details and answers to technical questions, the same page points visitors to the support center.